Owen sends requests to his bot from the train and wants a small sign that each message arrived. He picked a favorite emoji for this in the Telegram plugin for Claude Code, but no reaction ever appeared and no error was shown.

The setting is `ackReaction` in `~/.claude/channels/telegram/access.json`, the emoji with which the bot reacts to inbound messages on receipt. It must come from Telegram's fixed whitelist of reaction emoji, and anything outside that list is silently ignored, which explains the missing error. The list includes 👀, 👍 and 🔥.

```jsonc
"ackReaction": "👀"
```

An empty string disables the acknowledgement reaction altogether. Owen can make either change from his Claude Code session:

```
/telegram:access set ackReaction 👀
/telegram:access set ackReaction ""
```